"Do I decide the style and write the content in one request, or separately?" Tomasz asked while sketching a script generator for a language school's video channel on the Claude API. He already had a prompt template for each style but no plan for choosing among them.

A routing workflow answers this by running in two steps. The first step is categorization: the application sends the user's input to Claude with a request to classify it into one of the predefined categories. The second step is specialized processing: the category result selects the appropriate prompt template, and that template is used to generate the content.

For Tomasz, a teacher's topic goes to Claude along with his list of genres. If Claude answers "Educational", his server selects the educational template and sends it to Claude to produce the script.